**Decision guide: what the prior-auth-review-skill tells Claude to do when something goes wrong**

This guide covers problems during a payer's prior authorization review run with the prior-auth-review-skill from Anthropic's anthropics/healthcare repository. The skill has two stages, Subskill 1 (Intake & Assessment) and Subskill 2 (Decision & Notification), and stores their results in waypoint files under `waypoints/`.

**A required MCP connector is unavailable.** Claude displays an error that lists the missing connectors.

**Subskill 2 is invoked but `waypoints/assessment.json` is absent.** The user is told to complete Subskill 1 first.

**A waypoint file cannot be written.** The error shows the file path, permissions and disk space are checked, and a retry is offered.

**A waypoint file would be overwritten.** Claude must never do this without asking for confirmation or backing the file up. It also checks that waypoint files have the expected structure before moving on.

**Confidence in clinical data extraction is below 60%.** Claude warns the user, states the confidence score and names the low-confidence areas. Three options are offered: continue, request additional documentation, or abort.

**Optional data is missing.** The review carries on with the data available, and Claude notes the limitations.

**An MCP or WebFetch lookup has an issue.** Claude explains what went wrong and what comes next. In the skill's example message, a provider NPI (provider identifier) that is not found in the database "will result in automatic DENY per policy."

Throughout operations such as MCP queries and data analysis, the skill also asks Claude to show progress so users can see what is happening.